Macaly Cloud, a plugin for building websites and web apps from Claude, lets users preview their work as they build it, publish it online, and connect their own domain. Its marketplace listing also describes two ways to keep working on an existing project afterward: the user can come back and update it through Claude, or continue in Macaly's visual editor.